`active-share-change`, `passively-stop-share` and `share-privilege-change` form the Share category of events in the Zoom plugin's reference table for the Zoom Video SDK for Web. `active-share-change` fires when someone starts or stops sharing. `passively-stop-share` fires when the user is forced to stop sharing, and `share-privilege-change` fires when share settings have changed.

```javascript
client.on('active-share-change', async (payload) => {
  const { state, userId } = payload;
  if (state === 'Active') {
    const element = await stream.attachShareView(userId);
    document.getElementById('share-container')?.appendChild(element);
  } else {
    await stream.detachShareView(userId);
  }
});
```